The monthly recap in Claude, a usage summary listed as Reflect on Free, Pro, Max and Ultra plans with memory on, has platform requirements worth checking when it doesn't appear. On iOS and Android, update the Claude app to its newest version. On iPhone and iPad, the recap needs iOS 26 or later for now. On the web and Claude Desktop, the updated Settings layout places the recap under **Settings > Wellbeing**.